**The Apollo corpus in "Knowledge graph construction with Claude"**

The Claude Cookbook guide "Knowledge graph construction with Claude" tests its pipeline on six short Wikipedia summaries: Apollo program, Apollo 11, Neil Armstrong, Saturn V, Buzz Aldrin and Kennedy Space Center. Summaries are fetched instead of full articles to keep token costs low. The documents share entities but name them slightly differently, which gives entity resolution, the merging of variant names, real work. A production pipeline would chunk full documents and keep the extraction logic identical.